Because a Zoom Windows Meeting SDK controller might not be available, its pointer should be tested for `nullptr` before use. Only then does code attach a listener through `controller->SetEvent(new YourListener())` and start calling the controller's methods. The audio feature illustrates the order that the Zoom plugin in anthropics/knowledge-work-plugins recommends:

```cpp
IMeetingAudioController* audioCtrl = meetingService->GetMeetingAudioController();
if (!audioCtrl) {
    std::cerr << "Failed to get audio controller" << std::endl;
    return;
}
audioCtrl->SetEvent(new AudioEventListener());
```

The pointer under test comes from the feature's getter, whose general form is `meetingService->Get[Feature]Controller()`.